Over several months, Ingrid's documentation team assembled a folder of subagent prompts for checking their docs: one looks for stale examples, another for broken terminology, and someone coordinates them by hand. She would like the coordination itself written down in a form she can read and rerun.

Claude Code's dynamic workflows suit this, because a workflow puts the plan into a script that holds the loop, the branching and the intermediate results. She doesn't have to redesign it from nothing. She can point Claude at the existing folder and ask for a workflow that does the same thing. The same approach works for an orchestrator built as a skill that fans work out. If the run behaves as she hoped, she can save it as a command afterward.